**Writing a cURL loop to fetch project names. What's the stop condition?**

Stop when `next_page` is `null`. Get Chat Project Usage and Get Project Usage, the two Claude Enterprise Analytics API endpoints that supply names for claude.ai project IDs, both return results in pages. After each response, repeat the same request with `page` set to the `next_page` value you just received.

If you copied the loop from your cost report code, check its exit test. The Usage and Cost Analytics API cost request is repeated until `has_more` is `false`, while these name lookups end on a `null` `next_page`. You can also skip the loop, since the SDK and the `ant` CLI can page through both endpoints for you. Reports by project are in beta for Claude Enterprise organizations with access to project tags.